**Q: I'm streaming with Claude for Foundation Models and appending each chunk to a string, but the text keeps repeating. What am I doing wrong?**

You're treating the stream elements as deltas, and they aren't. In Claude for Foundation Models, the beta Swift package for the OS 27 betas, `streamResponse(to:)` on a `LanguageModelSession` returns the response incrementally, and each element is a cumulative snapshot. A snapshot holds the response so far, including what earlier elements contained.

```swift
let stream = session.streamResponse(to: "Summarize today's top science stories.")
for try await partial in stream {
  print(partial.content)
}
```

Appending snapshots duplicates the earlier text. Replace your displayed string with `partial.content` on each iteration.